Claude Fable 5.2 thinking blocks treat a changed MCP connector tool list as an edit. If the tools that an MCP server exposes differ between two requests, preserved thinking counts that difference against Claude Fable 5.2 blocks, while blocks from Claude Fable 5.1 and Claude Opus 5.5 are not affected. The advice is broader than that one model: on any model with preserved thinking, test the MCP integration, or pin the server's tool list where pinning is supported.